Kofi handles customer communications for a hosting provider. His company apologizes in a particular way, and he finds that tone hard to describe in a prompt. He does remember one incident review from last year that got it exactly right.

That old document is what Claude Cowork needs. Kofi drops the past review into the working folder, the folder that he gave Claude access to in the Claude desktop app and that already holds his postmortem template and incident files. With an example to match, Claude follows the review's structure and the apology tone that his brand uses. Kofi picks a review he was proud of, since that is the one the new draft will be modeled on.